A projected check has to be readable from the back of the classroom, so each item gets a slide to itself showing its prompt, its figure if it has one, and its choices at a size that carries that far. No answers and no teacher notes go on the deck, and neither does anything else. Claude receives this rule from the `k12-check-for-understanding` skill, which Anthropic publishes for building 1–3 item formative math checks.